**The message `reach the self-hosted agent proxy at`**

A failure message that contains `reach the self-hosted agent proxy at` comes from a Claude Code runner that has the self-hosted Agent Proxy's address. The same message gives the proxy's host and port and the reason for the failure. It results from a check before each session: the runner tries for 5 seconds to connect to the proxy and complete a TLS handshake, and it fails the session if it can't. The reason in the message tells you which checks to run.